Midway through a session, a screenwriting tool told Claude to write in British spelling and withdrew a tool that renames characters. After the older turns were condensed, neither change seems to be in force.

Both were made inside messages that got summarized. With on-demand compaction on the Claude API (beta `compact-2026-09-04`), text instructions in `role: "system"` messages stop applying once the `compaction` block is adopted, meaning it has replaced those messages. The same goes for `tool_addition` and `tool_removal` blocks, which add or withdraw tools mid-conversation.

The application re-declares what should persist, in a `role: "system"` message directly after the new `user` turn of the adopting request. One exception covers tools only: if the block has a `tool_changes` field, the tool changes carry over and are not re-declared. The spelling instruction needs restating either way.